**`fallbacks` targets and refusal categories in migrated code**

`fallbacks` lets a declined request run again on another model. The parameter is in beta on the Claude API and Claude Models on Google Cloud (Anthropic managed) and requires the `server-side-fallback-2026-07-01` beta header. When a Claude Fable 5.2 request spells out a list, each model in it should be one of Claude Fable 5.2's permitted fallback targets. Migrated code should also handle all values of `stop_details.category`, since Claude Fable 5.2's safety classifiers cover more categories than Claude Opus 5's.